**`PreSkillShellCommand` settings entry on macOS and Linux (Claude Code)**

A `PreSkillShellCommand` entry in `.claude/settings.json` makes Claude Code (v2.1.332 or later) run a script before each matching shell command injected while a skill loads. The entry below, for macOS and Linux, runs the blocking script `block-rm.sh` in exec form. On Windows, replace the `command` and `args` values with Windows ones.

```json
{
  "hooks": {
    "PreSkillShellCommand": [
      {
        "matcher": "Bash|PowerShell",
        "hooks": [
          { "type": "command", "command": "${CLAUDE_PROJECT_DIR}/.claude/hooks/block-rm.sh", "args": [], "onFailure": "block" }
        ]
      }
    ]
  }
}
```